**Will the API key that my Go app uses for Claude also work for registering our bucket?**

*It's already in `ANTHROPIC_API_KEY`, so reusing it would be handy.*

These requests call for a different credential. Every Admin API request for Enterprise Frontier Safeguards (EFS, in beta) customer-owned storage uses an access token with the `org:admin` scope, and the account behind that token must have the admin role. For the Anthropic Go SDK, as for the other SDKs, set `ANTHROPIC_AUTH_TOKEN` to the token and remove the key from that environment:

```bash
export ANTHROPIC_AUTH_TOKEN="<your org:admin access token>"
unset ANTHROPIC_API_KEY
```

The `unset` line matters. With both variables present, the SDK sends the API key and your token goes unused. The token is short-lived, so get a new one after a 401 error.